A build engineer has a nightly script that continues a Claude Code session a colleague began under a different account. One night the script stops before continuing, while a similar script on another machine carries on as before.

Claude Code 2.1.341 changed `claude -p` to stop before continuing a session that belongs to another account or another API key. The changelog marked the change as rolling out, which would fit two machines behaving differently.

If he wants the script to continue such a session, either of two switches lets it:

```
--allow-account-switch
CLAUDE_CODE_DISABLE_ACCOUNT_DIALOG=1
```

The first is a flag and the second is an environment variable. He adds one of them to the nightly job, and `claude -p` continues the other account's session.